**Q: Do I have to hand-edit a config file to give Claude Code my Discord bot token?**

No, a command writes the file for you. Once the Discord channel plugin is installed (channels are a research preview feature of Claude Code that push events into a running session), run this in Claude Code with the bot token you copied from the Discord Developer Portal:

```
/discord:configure <token>
```

The token is saved to `~/.claude/channels/discord/.env`.

There is also an environment variable option: set `DISCORD_BOT_TOKEN` in your shell environment before launching Claude Code. With the token configured, exit and restart using `claude --channels plugin:discord@claude-plugins-official` so that messages to your bot can reach the session.